# Turn timing and the prompt cache in Managed Agents sessions

The gap between one turn and the next can affect what a Claude Managed Agents (beta) session pays per token. Cache entries have a time to live (TTL) of 5 minutes by default. Turns that arrive back to back inside that window benefit from cache reads, and cache reads reduce per-token cost. The price of a cache read differs by model, so no single discount figure applies to all of them.

Evidence of caching appears in the session object's `usage` field, spelled `Usage` in C# and Go. The field accumulates over the session's life and reports token counts alongside server tool use, active time, and tracked list cost. To read the latest totals, fetch the session after its status becomes idle.

```json
{
  "input_tokens": 5000,
  "output_tokens": 3200,
  "cache_read_input_tokens": 20000,
  "cache_creation": {
    "ephemeral_5m_input_tokens": 2000,
    "ephemeral_1h_input_tokens": 0
  }
}
```

In this session, 20,000 tokens came from the prompt cache, four times the 5,000 in `input_tokens`. That smaller number covers uncached input only, summed over all model calls, so quoting it as the session's input omits everything that was cached. The `cache_creation` object reports cache-creation tokens by cache lifetime: 2,000 under `ephemeral_5m_input_tokens` and none under `ephemeral_1h_input_tokens`. Finally, `output_tokens` gives 3,200 as the total output of all model calls in the session.

Because the totals are cumulative, two snapshots taken after successive idle points can be subtracted to show how many cache-read tokens were added between them.